A chemist spent months tuning the standalone Claude Science app to her habits and dreads rebuilding it all in Claude. When she adds her work at claude.ai/move-claude-science, several extras are optional choices alongside her projects: memories about her, Specialists, custom skills, and, on Pro, Max and Ultra, the websites she allowed. Each Specialist arrives as its own plugin that she can turn on or off. Custom skills include drafts, uploads and GitHub imports. Skills she published are already in Claude, and featured connectors are included in Claude Science.

Two conditions change this. On Team and Enterprise, Specialists and custom skills stay behind if the admin blocks custom skills. In an organization with HIPAA compliance enabled, skills, Specialists and memories don't come over.